A Claude Managed Agents (beta) memory store that should stop taking writes and stop being attached to new sessions, while staying readable through the API, can be archived. Deletes and redaction also remain available in that state. Because an archived store can't be unarchived, the step suits a store that is finished for good, such as one for a completed project. The call is `POST /v1/memory_stores/{memory_store_id}/archive`, known as ArchiveMemoryStore.